**Where the marketplaces and the paging token sit in the JSON**

Code that parses the 200 reply from `GET /v1/organizations/plugin_marketplaces` reads two keys at the top of the JSON object. The plugin marketplaces themselves arrive as an array of objects, found under `data`. The token for retrieving further results is found under `next_page`, and the parser has to allow for null there as well as a string. This two-field body is what the Claude Plugins API returns from List Plugin Marketplaces, available to Claude Enterprise organizations only.